**Phonics lesson scope in `k12-lesson-plan-creation`**

The `k12-lesson-plan-creation` skill, included with Claude for Teachers, tells Claude to match a K–2 phonics lesson's scope to the request. A single-pattern introduction such as "a lesson on magic-e" is a focused 30–40 minute lesson covering one pattern, for instance a_e alone, with the others left for later lessons. Its steps are a warm-up on the prerequisite sound, teaching the pattern, guided practice, independent practice and an exit ticket. When the teacher names a whole category such as "r-controlled vowels", the lesson covers the category's distinct sounds: ar, or, and er/ir/ur treated as one sound.